**Which account and path to use when updating the Agent Proxy's Claude Code**

The binary to update on a proxy VM is the `claude` that the systemd unit starts in its `ExecStart`, and it has to run as the account that the proxy uses. Read both values from your unit. You stay in your own login and terminal and switch accounts with `sudo -u`. The output `Successfully updated from`, along with the old and new versions, confirms the change. For a self-hosted Agent Proxy whose account is `agent-proxy`, the Claude Code update command is:

```bash
sudo -u agent-proxy -H /var/lib/agent-proxy/.local/bin/claude update
```